A consultant keeps personal AWS files in `~/.aws` and wants work files elsewhere. She uses Claude Desktop (7.37095.0 or later) on Amazon Bedrock and connects over SSH to a Linux server, where the Claude Code engine signs in with the server's AWS profile.

The `inferenceBedrockAwsDir` key handles this. It is set to a folder under the user's home directory, such as `~/corp-aws`, and not to the home directory itself. Because the key applies to both the host and the device, her laptop's AWS files must be in that folder as well.

If she uses another folder and `inferenceBedrockProfile` isn't set, the engine uses the profile `default`. A single sign-on profile is the exception to moving files: it should remain in `~/.aws` on both machines.